A solo in-house lawyer finishes reading a long assessment of an AI tool and asks what he should do now. He wants options laid out, and he wants to make the call himself.

The aia-generation skill, which drafts AI impact assessments in the ai-governance-legal plugin of Anthropic's claude-for-legal repository, closes with a next-steps decision tree. It follows the `## Outputs` section of the plugin's CLAUDE.md configuration file.

There are five default branches: draft the X, escalate, get more facts, watch and wait, and something else. The skill calls them "a starting point, not a lock-in" and tells Claude to customize the options to what it just produced. It also settles who decides: "The tree is the output; the lawyer picks."